**Telling the API which credential store to archive**

Mei is building an internal admin panel. Each row lists one of the stores that hold credentials for her company's agents, and she is wiring up an "Archive" button. She has the display name and the ID of each row and wonders which one to send, and where.

Those stores are vaults in the Claude API. The beta Archive a Vault endpoint, `POST /v1/vaults/{vault_id}/archive`, has exactly one path parameter: `vault_id`. It is a string, and it is the unique identifier of the vault to archive.

Mei's button therefore puts the ID into the URL. For a vault displayed as "Example vault" with the ID `vlt_011CZkZDLs7fYzm1hXNPeRjv`, the path is:

```
/v1/vaults/vlt_011CZkZDLs7fYzm1hXNPeRjv/archive
```

The display name stays in her interface, since the path identifies the vault by `vault_id` alone.